Claude's responses are engaging, and that quality makes them suited to applications that need rich, human-like interactions. Anthropic describes this trait alongside the strengths of its current models, which are Claude Fable 5.2, Claude Opus 5.6, Claude Sonnet 5.6 and Claude Haiku 5.5. Developers who would like shorter replies can steer the model toward a chosen length through prompt engineering.